A first-year teacher in Texas is reading the tiered plan for her history lesson and wonders where each group of students is supposed to start. One cell is only a dash, and she suspects something is missing.

The row she is reading is Entry point / grounding, in the Tier Design table that Anthropic's `k12-lesson-differentiation` skill specifies for social studies teacher plans. For Below (Group A), the cell lists the 4–6 key vocabulary terms addressed and the status of the sourcing routine, which is either scaffolded via a named type of annotation frame or already established. For Above (Group C), it gives the forward standard from the state's vertical alignment, written as a code plus a gist of at most 10 words.

The At (Group B) cell is "—" by design, since the template allows a dash wherever a field doesn't apply to a tier.